**Sharing a host between token issuing and APIs**

If the server that issues your access tokens lives on the same host as the APIs Claude will call with them, the issuing address needs its own folder; `/oauth2` plays that role in `https://auth.example.com/oauth2/token`. With separate hosts, such as `auth.example.com` for tokens and `api.example.com` for the APIs, the requirement is already met. Claude Tag sets this as a prerequisite for the token endpoint in an authorization server connection.